Where does Claude look when Aisha, owner of a yoga studio, asks to rerun a report she set up earlier? She recalls that its definition once had to be saved outside the usual place, and she has also attached a file to her message.

The report-builder skill in Anthropic's small-business plugin sets a fixed search order. Claude checks `saved_reports.md`, the skill's own file of saved definitions, first. Next it checks `report-definitions.md` in the working directory, and after that anything the owner attached. More than one location is needed because the skill folder is often read-only in an installed runtime. When that blocks a write, the definition goes to `report-definitions.md` instead. Aisha's definition could be in any of the three places, and her attachment is the last one consulted.